Where do the many agents in a background orchestration program come from in Claude Managed Agents (beta)? Either the program defines them on its own, or the developer gives it a list and the program selects from that list. Progress through the resulting run is tracked phase by phase. The approach that works this way, with a program written by the session's agent, is named dynamic workflows.